A parent organization changes which keys work with the beta Safety Cases API on Claude Platform. Once an organization joins one, the Console Admin API keys that it created before the join lose their access, and listing Safety Cases with them returns 403. The remedy is for an organization admin to create another Console Admin API key and use that one. Delete any Console Admin API keys that are no longer needed.